**Who is the MeetGeek MCP Server meant for, and what would they do with it?**

Developers and organizations are the audience named in the Claude marketplace listing for the MeetGeek MCP Server. The listing says the server enables them to integrate meeting data and AI-generated insights directly into their internal tools, workflows and applications. The data comes from MeetGeek.ai, an AI-powered assistant that records, transcribes and analyzes meetings. A developer who wants meeting transcripts or summaries inside an internal application, for example, fits that description, because the server gives programmatic access to them on top of the official MeetGeek API.